**Two models in one app, two thinking defaults**

An application sends the same Messages API request to `claude-opus-5-6` and to a second model, also Claude 4.6 or later, that doesn't think unless asked. The first needs nothing extra, because thinking is its default. For the second, the request has to turn thinking on, and the way to do that is the adaptive thinking type. In Python, it is one more argument to `messages.create`:

```python
thinking={"type": "adaptive"},
```

The addition applies to Claude 4.6 and later models whose default for thinking is off.